For a 128-year-old family business, a focus on responsible AI counted as much as performance when picking a default model. That business, Cox Communications, works mainly on Amazon Web Services and settled on Claude after comparing models side by side on its own use cases. In a Claude customer case study from June 29, 2026, Cox's Eric Pace said of Anthropic's models: "The outputs are more aligned to the business problems we're trying to solve, and they align to our responsible AI principles." His advice for AWS work was to use Anthropic by default.